Elena maintains the website for a community theater. She asked Claude Code to tidy the stylesheet, and now the ticket page looks wrong in her browser. Her first thought is to hunt for last month's backup folder and copy the old file over by hand.

Git already gives her a way back. When a change made by Claude Code produces an unexpected result, the repository's git history remains untouched until she commits. The edit has not been recorded in history, so `git checkout` undoes it.

The condition is that she has not yet committed, which is true here: she only reloaded the page to look. Elena uses `git checkout` to undo the stylesheet change, confirms that the ticket page is back to normal, and then gives Claude Code a narrower request.